A default Monday-morning sweep, an ad-hoc counterparty-scoped run and a post-signature deviation check are the three kinds of run for which Anthropic's Renewal Watcher managed-agent template supplies an example steering event. The sweep corresponds to the first example, and the remaining two examples handle the other cases. All three are kept in the template's `steering-examples.json` file in the anthropics/claude-for-legal repository.